In a translation agency's agent, history lives in a custom class named `Ledger`, and a method called `fold()` quietly rewrites old turns. `prefix_diff.py --scan`, which searches source code for edit patterns, reports nothing about it. The agent runs on Claude Mythos 5.1, where preserved thinking means the Claude API drops reasoning or fails a request after an edit to earlier turns.

A scan with no leads is not proof of compliance, since an application can express an edit in words the patterns do not know, and a scan with leads is only a reading list. The instrument for finding edits is the pair diff:

```text
python3 shared/preserved-thinking-migration/prefix_diff.py captures/conversation-0001.jsonl
```

It reports `MATCH` or `MISMATCH` for each pair of consecutive requests. A pair with 0 replayed thinking blocks in the later request proves nothing about preserved thinking.